**`schedule` trigger with the Claude Code GitHub Action**

A `schedule` trigger runs `anthropics/claude-code-action@v1` on a cron timer; `"0 9 * * *"` fires at 9:00 UTC. The optional `workflow_dispatch` trigger adds manual runs from the Actions tab. A scheduled run doesn't post a comment on its own, so you read the report in that run's log.

```yaml
name: Daily report
on:
  schedule:
    - cron: "0 9 * * *"
  workflow_dispatch:
jobs:
  report:
    runs-on: ubuntu-latest
    permissions:
      contents: read
      issues: read
      id-token: write
    steps:
      - uses: anthropics/claude-code-action@v1
        with:
          anthropic_api_key: ${{ secrets.ANTHROPIC_API_KEY }}
          prompt: "Generate a summary of yesterday's commits and open issues"
          claude_args: |
            --allowedTools "mcp__github__list_commits,mcp__github__list_issues"
```